**Is it safe to tidy up old async tool calls in a Claude agent's history?**

*My Go agent overwrites an async tool's result in place as the job progresses, and deletes the call once it finishes. It worked for days. Now long sessions sometimes fail with `The block is bound to a different conversation`.*

That cleanup is one known cause of the error. It happens when an async tool call was still running during compaction at a token threshold, and your code later edited or removed the call.

Leave such a call and its latest result untouched in `Messages` (the name in the Go and C# SDKs; elsewhere it is `messages`). When a later result arrives, send it in a new block. If your history has no such call, the error has a different cause.